A meeting recap, which returns a summary after end customers hold a meeting, can land in either Claude Platform class. It is non-promptable, for the reason of limited instructions, if the developer alone writes the instructions and end customers cannot add to or change them. It is promptable if end customers can obtain open-ended output in any of three ways: tailoring the instructions in their own words, prompting edits to the recap, or opening a chat.